A catering company's menu planner uses built-in file tools plus one home-built tool that looks up supplier stock. Its developer wrote a handler expecting to wave through each harmless action, but file edits finish without the handler doing anything, while stock lookups still arrive and need work.

This is the "runs" outcome of the `auto` permission policy in Claude Managed Agents, where the server evaluates each tool call. A call the server determines to be safe executes just as it would under `always_allow`, without reaching the client for a decision.

Custom tools are the exception, because the application executes them. A safe custom call does reach the client, as an `agent.custom_tool_use` event marked `allow` in `evaluated_permission`. The application then runs the lookup and sends back a `user.custom_tool_result` event.

Safe calls run before any person sees them and may not be reversible; a tool needing review belongs on `always_ask`.